**Decision guide: what to re-run after setting up the corporate-legal plugin**

Anthropic's corporate-legal plugin stores a practice profile written by its cold-start-interview skill. The interview can be revisited in several ways, and the right one depends on what prompted the return.

**A skill's output feels off after a quick start.** The quick path fills materiality thresholds, disclosure schedule format and board-minutes format with defaults. The closing message of that path says odd output usually traces to a default that should be tuned, and that the skill concerned will say which. To redo that one part of the interview, run:

```
/corporate-legal:cold-start-interview --redo <section>
```

**The quick setup is no longer enough.** The whole interview is available at any time:

```
/corporate-legal:cold-start-interview --full
```

**The integration report showed ✗.** An integration is an outside service that the plugin reaches through an MCP connector. The ✗ mark means it was not found, and the report line names the manual alternative that the feature will use and how to connect the service. Once it is set up, run the check again:

```
/corporate-legal:cold-start-interview --check-integrations
```

**The integration report showed ⚪.** This mark means the connector is configured but was not verified. Follow the one-line how-to that accompanies it and open the MCP settings to confirm the connection.

**The integration report showed ✓.** The connector was tested and responded, so that integration needs no further step.